`best` does not work as an entry in the `availableModels` list of a Claude apps gateway policy, because the gateway doesn't match it to any model. An admin who is setting `enforceAvailableModels: true` so that Claude Code sessions start on an allowed model should replace `best` with `opus` in that list:

```yaml
- match: {}
  cli:
    availableModels: [opus]
    enforceAvailableModels: true
```